**Recovery from unparseable tool calls in Claude Code**

Unparseable tool call recovery is how Claude Code handles a tool call that it cannot parse. Claude Code 2.1.307, released on October 21, 2026, improved this handling: the call is retried up to twice, and only after those retries does the turn end with an error. The command `claude --version` shows whether the installed release includes this behavior.